Steps 4, 5, 8 and 11 are the gated points on the way from a customer inquiry to a quote in the claude-for-manufacturing plugin. Step 4 is where the open questions get sent (Gate 1), and step 5 is where the estimator confirms the bid/no-bid call (Gate 2). At step 8 the design, the tolerance reading and the operation list are confirmed (Gate 3), and at step 11 the quote is released (Gate 4). These four gates belong to Chain 1, RFQ to quote.